# How to run a live translation with Claude on your phone

These steps apply to live translation, the beta feature that lets two people talk in person through one shared phone. You need a Pro, Max, or Ultra plan and either Claude for iOS on an iPhone or Claude for Android.

1. **Open a chat.** Launch Claude on your phone and start a chat.
2. **Make the request.** Ask Claude to translate, with a message such as "Help me talk with someone who speaks French."
3. **Review the card.** A card appears with two languages on it. If either is wrong, tap it to change it.
4. **Inform the other person.** Before going further, let them know two things: that AI is doing the translating, and that the conversation will be saved as text in your chats.
5. **Position the phone.** Set it down between the two of you.
6. **Tap "Start."**

Each of you then sees a short notice, written in your own language, that Claude is an AI translating the conversation. Once it has appeared, take turns talking. Neither person has to tap anything between turns.

While you talk, the screen is divided by language. The other person's language sits at the top, and yours is shown below it.

When you're done, tap the close button. The conversation also ends if you leave the app or lock your phone, so keep Claude open and the phone unlocked until both of you have finished.

Claude can mistranslate, so don't depend on live translation in medical, legal, or emergency situations.